**What a GitLab job must know to reach Google Cloud's Agent Platform with Claude Code**

Four pieces of information connect a GitLab CI/CD job running Claude Code to Google Cloud's Agent Platform through Workload Identity Federation, and each goes into a required CI/CD variable. The region, such as `us-east5`, is stored in `CLOUD_ML_REGION`. The Google Cloud project ID belongs in `GCP_PROJECT_ID`. The email address of the service account goes in `GCP_SERVICE_ACCOUNT`. The identity provider's resource name, with its `//iam.googleapis.com/` prefix left off, is the value of `GCP_WORKLOAD_IDENTITY_PROVIDER`. Claude Code's GitLab integration is in beta, so features may change.